Get User Profile on Google Cloud (Anthropic managed) retrieves a Claude user profile, the record of an entity a platform serves, through `claude.googleapis.com`. The URL includes the Google Cloud project, the `global` location and `claudeOrganization/invoke` before the `/v1/user_profiles/` path. Authentication uses a bearer token printed by gcloud from application default credentials.

```bash
curl https://claude.googleapis.com/v1/projects/$ANTHROPIC_GOOGLE_CLOUD_PROJECT/locations/global/claudeOrganization/invoke/v1/user_profiles/$USER_PROFILE_ID \
    -H 'anthropic-version: 2026-10-21' \
    -H "Authorization: Bearer $(gcloud auth application-default print-access-token)"
```